To have an agent's output validated against a JSON Schema in the Python Agent SDK, wrap the schema in a dictionary with two keys, neither of which is optional. Put your schema definition under `schema`, and set `type` to the only accepted value, `"json_schema"`. This shape is called `OutputFormat`, and you hand the dictionary to the `output_format` field of `ClaudeAgentOptions`.

```python
# Expected dict shape for output_format
{
    "type": "json_schema",
    "schema": {...},  # Your JSON Schema definition
}
```